The event type `user.interrupt` is the cancel command of Claude Managed Agents. It overtakes any user messages still waiting in the session's queue and forces the session into the `idle` status. In the TypeScript SDK it goes through the beta sessions API:

```ts
await client.beta.sessions.events.send(sessionId, {
  events: [{ type: 'user.interrupt' }],
});
```

Map user commands such as "stop", "nevermind" and "cancel" to this call. One state defeats it: when a session created with a budget has paused at that budget (`stop_reason: budget_reached`), the interrupt is accepted and then ignored. It is never persisted, and the session stays exactly as it was.